**Two cloud session additions in Claude Code 2.1.312**

Choosing an effort level for a routine that runs in the cloud became possible on October 27, 2026, with Claude Code 2.1.312. The control was placed in the model picker shown while a routine is created or edited. Writing a setup script also got colors, line numbers and a Copy button, which came from a new Bash editor in the setup script box of cloud environment settings.